**Reaching AWS and Google services from Claude Tag**

To let Claude call a cloud provider from Slack, a Claude Tag admin adds a custom connector and picks the credential type that fits the target. With an AWS access key pair for signing requests to AWS service endpoints, the type is **AWS SigV4**. With a service-account JSON key for Google Cloud APIs, or for Google Workspace services such as Drive and Calendar, the type is **GCP access token (with Service Account Key)**. When the Google Cloud service sits behind Identity-Aware Proxy, the admin chooses **GCP IAP (with Service Account Key)** instead.